# Drafted by the Kit, Decided by People: A Comparison

In Anthropic's On-Call Kit, Claude investigates alerts and a human decides what to do. The kit's fictional example, a checkout on-call at an invented web shop, shows that division at several points.

| Area | What the kit or Claude supplied | What the humans did |
|---|---|---|
| Paging thresholds | Suggestions mined from past incidents | Accepted the decline-rate suggestion and tightened the latency one |
| Routing | Two flagged conflicts | Resolved both in favor of who actually responds |
| Flag ramp, INC-372 | A written ramp plan | Executed it by hand in four minutes |
| Paging after shadow | A paging routine, held back at install | Kept paging human for another month by choice |

The first two rows belong to Phase 2, the Interview, which also bound deploy windows to the release channel and confirmed the read-only guarantee. Its output was a completed `ONCALL.md`.

For INC-372, the fictional diagnosis ended with a plan to step the new-checkout-flow flag from 25% to 10% to 0%, with 10-minute holds and an abort-and-restore condition if the decline rate moved. Claude wrote the plan and a human ran it.

Knowledge also moved from people to the playbook. During the shadow period, when the alert-watch routine posted to a review channel, two webhook-lag misses revealed that humans checked queue-consumer restarts from muscle memory while the reference did not. A PR added a correlation-table row with provenance `seen 2×`. After shadow exited, alert-watch was repointed at the live threads.

According to the example, the team wrote no playbook from scratch. Its 41 incidents already held the playbooks, and the kit contributed extraction, review and gating.